A campaign planner wants companies whose names start with "Acme", and later a list filtered by whether an account has a matching deal. The Salesforce REST API reference in Anthropic's claude-tag-plugins repository lists the filter operators of SOQL, Salesforce's query language: `=`, `!=`, `<`, `<=`, `>`, `>=`, `LIKE`, `IN (...)`, `NOT IN (...)`, and `INCLUDES` / `EXCLUDES` for multi-picklist fields. `LIKE` uses `%` as its wildcard and works on strings only. Conditions combine with `AND`, `OR` and `NOT`, and parentheses group them. For the second list, semi-joins and anti-joins filter one object by a subquery on another, in the form of the second line below.

```
SELECT Id, Name FROM Account WHERE Name LIKE 'Acme%'

WHERE AccountId IN (SELECT AccountId FROM Opportunity WHERE ...)
```